Lucía runs support tooling at a software company. She wants Claude to follow the team's tone rules in the support Slack channel, so she pastes the same guidance into each new thread. She also needs to get into the on-call setup, and she is not an Owner.

On the Enterprise plan, both jobs fall under the **Claude Tag Admin** permission, which an Owner grants through a custom role. It lets a member administer Claude Tag, Claude's presence in Slack, without the Owner role.

With it, Lucía can edit workspace and channel settings at `claude.ai/admin-settings/claude-tag`, such as custom instructions and the default model. She enters the tone rules there as the support channel's custom instructions rather than pasting them repeatedly. She can also open on-call setup at `claude.ai/oncall`. A few settings, including **Channels Claude can search**, remain with Owners.